**Our product manager says customers shouldn't see Claude's reasoning on screen. As far as I know, the only fix is to turn thinking off. Right?**

No. Hiding the reasoning and removing it are separate things on the Claude Messages API. If all you want is to keep thinking text away from users, set the thinking `display` field to `"omitted"` and leave thinking on.

Turning off thinking is a bigger change: Claude answers with no reasoning first, which lowers quality on tasks with several steps. Many models don't allow it either. Claude Sonnet 5.6, for example, always thinks. The two settings also don't combine: once `thinking.type` is `"disabled"` or `"between_tools"`, the `thinking` object takes no other field.